**Code Review: Status Handling in a Claude Managed Agents Monitor**

The change under review maps the status of a Managed Agents session to an action. The author's mapping is this:

| Status | Proposed action |
|---|---|
| `error` | Alert the team |
| `rescheduling` | Mark the job as failed |
| `idle` | Mark the task as finished |
| `terminated` | Mark the job as failed |

**The `error` row never matches.** Sessions have four statuses: `rescheduling`, `running`, `idle` and `terminated`. To catch errors, watch the event stream for `session.error` events.

**The `rescheduling` row gives up too early.** This status follows a retryable error. The session is being (re)scheduled and stands ready for the orchestration system to pick up, so it should not be recorded as a failed job.

**The `idle` row hides blocked work.** An idle agent may have finished its task and be awaiting a `user.message`. It may equally be stuck until a `user.tool_confirmation` or `user.custom_tool_result` arrives, or paused after hitting the session budget cap. Branch on `stop_reason`, which carries the explanation.

**The `terminated` row mislabels successes.** A session terminates on completion as well as after an unrecoverable error. Fetch the session before labeling the outcome. Either way the state is irreversible and the session unusable, so the monitor should stop sending it work.

Requested changes: move error detection to the stream, treat `rescheduling` as still in progress, inspect `stop_reason` on `idle`, and add a fetch on `terminated`.